Viktor, an Azure administrator, is about to give the whole marketing group access so they can use Claude in PowerPoint with their own work logins. He assumes the access only lets them send prompts.

It allows more than that. Keyless Foundry sign-in for the Claude add-in for Microsoft 365 requires granting the users or groups who sign in the Cognitive Services User role on the Microsoft Foundry resource. The add-in uses the role only to send requests to the Claude deployments. In Azure, however, those users can also list the resource's API keys, and an API key gives full access to the resource. They can use every other data action too, such as reading agent threads and messages or reading connection credentials. Viktor should review the role's entry in Microsoft's list of built-in AI roles before he assigns it.